# Design note: Google credentials in managed settings on Google Cloud's Agent Platform

**Context.** Claude Code in the terminal takes its connection to Google Cloud's Agent Platform from the Enterprise Admin Console, and developers are meant to use in-app Google or Workforce Identity sign-in. The computers' managed settings still set `GOOGLE_APPLICATION_CREDENTIALS`. What that variable does depends on **Vertex AI base URL** on the **Connection** page.

**With an empty field or Google's own service address.** Claude Code doesn't use or offer the in-app sign-in on that computer. It signs model requests with the computer's credentials, here the file that the variable names. `GCE_METADATA_HOST`, `GCE_METADATA_IP`, and `METADATA_SERVER_DETECTION` with the value `assume-present` have the same effect. In `/status`, the **Managed settings (remote)** row names the variable and shows `your organization's sign-in to its cloud provider is not used`.

**With any other address.** `METADATA_SERVER_DETECTION` leaves the in-app sign-in alone. The other three variables fall under a broader rule: when the console's base URL isn't the cloud provider's own service address and the managed settings set a cloud credential, Claude Code doesn't use the console connection. `/status` names the credential. For this rule, a VPC endpoint is treated as the provider's own address, while on Microsoft Foundry no base URL is.

**Decision.** Take the variable out of the managed settings and have developers start Claude Code again.

**Consequence.** Deleting the setting doesn't invalidate the credential. Any session, background job, or program that already holds it can go on using it, also at the base URL. If the credential must stop working on developers' computers, revoke it at Google Cloud as well.